**Usage limits in the unified Claude experience**

The unified Claude experience puts chat and Claude Cowork in a single conversation, and it counts all activity against the usage limits of the person's plan. A quick question counts, and so does multi-step work such as research, a report, a spreadsheet, or a presentation. The experience is offered on Pro, Max, and Ultra plans on web, desktop, and mobile, and on Team and Enterprise plans where **Chat and Cowork unified** is turned on.